**Prefill plus `output_config.format` in one Claude API request: allowed?**

It isn't. Message prefilling, where you supply the beginning of Claude's response yourself, is incompatible with JSON outputs, and any request that sets `output_config.format` is using JSON outputs. Drop the prefill and let the schema define the shape of the answer. In this Ruby SDK example, the messages contain only the user turn:

```ruby
client = Anthropic::Client.new

class Lead < Anthropic::BaseModel
  required :name, String
  required :email, String
end

message = client.messages.create(
  model: Anthropic::Model::CLAUDE_OPUS_5_6,
  max_tokens: 1024,
  messages: [{ role: "user", content: "Extract the lead: John Smith (john@example.com)" }],
  output_config: { format: Lead }
)

puts message.parsed_output
```

The SDK derives a JSON schema from the class, and the typed result is in `parsed_output`.